**Requirements for artifact templates in Claude Code**

Artifact templates, such as Claude Design or Claude Docs on claude.ai, can be started from Claude Code under these conditions:

- Artifacts must be available in the session. They are offered on Pro, Max, Ultra, Team, and Enterprise plans.
- On Team and Enterprise plans, the template must be turned on for the organization. An Owner turns it on under **Organization settings > Artifacts** on claude.ai.
- On Enterprise plans with custom roles, your role must include the template.

Docs and Sheets also need the Claude Docs connector.